A battlecard created by Claude is a competitive reference for sales reps, structured for quick lookup during sales calls. Its center content can be split into tabs: vulnerabilities (the competitor's weak points, with questions to ask), talk tracks (exact wording to use), discovery questions, objections (the objection, what to say and the proof points to reference) and positioning (how to reframe the competitor's claims). A sidebar can list red flags that signal when to walk away from a deal, along with win metrics.